The SignalWire plugin in the Claude marketplace covers five technical areas of building SignalWire applications. Its listing names them in this order: SWML call flows, REST APIs, the Server and Browser SDKs (software development kits), SWAIG functions, and debugging. These topics support the plugin's purpose of building SignalWire voice, messaging, video, and AI agent applications.